A solo practitioner in Fukuoka had a client dispute that touched a statute, a line of court decisions, a commentary book and an official guideline. Checking each kind of material in a separate place was eating his afternoons, and he wanted one search that covered them together.

Legal Brain Agent, a plugin on the Claude marketplace developed by Bengo4.com, is described as doing this. According to its listing, it cross-searches vast information sources, including statutes, case law, books and guidelines, and it carries out complex research and tasks autonomously. For his dispute, that means one agent looking across all four kinds of material instead of four separate lookups. He would reach it from Claude through the Legal Brain Agent MCP server, which requires a paid contract.